**Meeting notes: picking the first eval for a recipe app built on Claude**

*Purpose:* the team plans to rewrite a prompt and needs an eval (inputs, a runner and a grader) that shows whether the change helps.

**1. Inventory.** The whiteboard listed a cuisine classifier, a review summarizer, a meal-planning agent loop and several smaller features. Marta noted that a list like this is normal, since one Claude app can easily hold ten things worth evaluating. The classifier and the agent loop would need different inputs and different grading, so they get separate evals.

**2. Decision.** One flow per eval. The review summarizer needs a number first because its prompt is the one being rewritten. A proposal for an app-wide benchmark was dropped.

**3. What "the app" means here.** Dev assumed the web endpoint; Marta assumed a batch script. The group agreed to name one entry point, meaning the function, endpoint or script that takes user input and produces the output that matters, and settled on the endpoint.

**4. Reading assignment.** Before any runner code is written, Dev reads enough of the endpoint to report five things: the model, the provider being called, the system prompt, the tools, and the form of the output (text, JSON, a tool trajectory or a file).

**5. Live state.** The summarizer pulls reviews from a production database. Such a dependency, like a search index or a customer's private documents, calls for fixtures or a test instance if runs are to be reproducible. Whether either exists will shape the rest of the design, so Marta checks this before the next meeting.